An entry with `"type": "custom"` declares a custom tool on a Claude Managed Agents agent. It belongs in the `tools` list of `client.beta.agents.create` in the Python SDK. The entry supplies a `name`, a `description` and an `input_schema` describing the tool's arguments. A `permission_policy` for that tool is written directly on the same entry.

```python
{
    "type": "custom",
    "name": "run_tests",
    "description": "Run the test suite",
    "input_schema": {
        "type": "object",
        "properties": {
            "test_path": {"type": "string", "description": "Path to test file"}
        },
        "required": ["test_path"],
    },
    "permission_policy": {"type": "auto"},
}
```